**When my web app breaks, I assume I have to copy errors out of the browser console and paste them to Claude. Is there a way around that with Claude in Chrome?**

You can skip the copying. Claude in Chrome, the browser extension available on Pro, Max, Ultra, Team, and Enterprise plans, can read browser console output itself, including errors, network requests, and DOM state. Developers can use this to identify and debug issues without leaving the browser.

The capability also fits the build-test-verify workflow with Claude Code: build in your terminal, deploy to a URL Claude can reach, test in the browser with the extension, and debug from the console logs that Claude reads directly.